The 90-day pilot roadmap in Anthropic's Enterprise AI Transformation Guide for Life Sciences ends with standing up a center of excellence during Days 61–90. The center is seeded with pilot champions and the validation practices already proven, so the second wave starts faster than the first. In that final month the organization also chooses its next use cases, letting cross-functional demand from its showcases guide the queue, and sunsets anything that didn't earn its place.